**Why only twenty rows come back**

Kwame builds a weekly export of employees' asks for higher Claude spending caps. He knows there were well over a hundred, yet his file always stops at exactly twenty rows.

Twenty is the default value of the `limit` query parameter on the Claude API's List Spend Limit Increase Requests endpoint, `GET /v1/organizations/spend_limit_increase_requests`, which is in the beta organization part of the API reference. The parameter is an optional number with a minimum of 1 and a maximum of 1000. Kwame never set it, so the default of 20 applied. He can ask for more:

```
GET /v1/organizations/spend_limit_increase_requests?limit=1000
```

At the other end, `limit=1` suits a quick look at the newest request, because results are ordered most recent first. To go beyond 1000, Kwame passes the response's `next_page` cursor in the `page` parameter.